An event coordinator remembers an awkward moment from a Slack thread about a venue booking. The team's AI assistant had answered a message that, read alongside the earlier discussion, needed no answer. He wonders what the assistant looks at now when it chooses whether to speak.

The assistant is Claude Tag, and the way it decides changed with a beta update that Anthropic announced on August 13, 2026, for Team and Enterprise accounts. Before that update, Claude Tag judged each Slack message on its own. Since then it draws on three things when deciding whether to respond: context from across the entire channel, its memory, and the user's standing instructions.

For the coordinator, this means the rest of the channel's conversation and any standing instructions he has given are part of the decision, where previously a single message was judged in isolation.